The night before committee, a middle-market banker expects two questions: what has shifted since last year, and whether his growth forecast is too optimistic. He considers rereading the old review and the borrower's quarterly narrative line by line.

Follow-up prompts to Claude cover both. For the year-over-year view, he goes back to his first conversation in Claude Cowork, where the ratio analysis was done, and asks:

```
what changed vs. the FY24 review — leverage, coverage, working capital
```

To test the forecast against the borrower's own words, he asks:

```
is my 8% FY26 growth too rich? what did the borrower actually say about the pipeline in their Q4 narrative
```

The second prompt shows whether anything in the borrower's commentary should move a cell in his model.